Teams that build on Amazon, Google or Microsoft clouds each have a route to the legacy Opus model released on July 24, 2026. On the AWS side there are three listings: Amazon Bedrock, Amazon Bedrock (bedrock-runtime), and Claude Platform on AWS. Claude Models on Google Cloud counts twice, once Google managed and once Anthropic managed. Microsoft Foundry adds a sixth, and the Claude API itself brings the total to seven platforms for Claude Opus 5.